# Self-test: five session situations in Claude Managed Agents (beta)

**1. A budgeted session stopped at its cap. What gets it moving?**
One of two budget updates does. A budget caps the list cost a session may consume, and you can either replace the cap with a new `max_list_cost` or drop it with `"budget": null`, which is permanent. Work that paused at the cap resumes automatically after either one.

**2. The cap is "2000" and the session has consumed $8 of list cost. Is "1200" valid? Is "800"?**
Amounts are in cents, so those are $20, $12 and $8. Lowering the cap to "1200" is valid because $12 exceeds $8. "800" is not valid, since a replacement has to be strictly greater than what was consumed.

**3. `GET /v1/sessions` is called with no `order`. Which session is first?**
The newest one is first. The sort key is creation time and the default direction is `desc`. Use `asc` for oldest first.

**4. Midway through paging, a client changes `limit` from 10 to 50 and passes its cursor as `page`. Another client flips `order`. Which one fails?**
The second gets a 400 error, because the opaque cursor encodes the `order` it was produced under. Changing `limit` is allowed, as is changing other filters, unless a new `created_at` filter excludes the cursor's position, which also returns 400.

**5. A session just went `idle`, and the file from its last turn is missing from the session's file list. Is it safe to delete?**
No. A file written at the end of the last turn can take a few seconds to be listed. Check again, download it, and only then delete, because deletion permanently destroys the files the session produced.